An in-game help assistant has an old startup trick: it asks the model for a one-token reply and throws it away, purely to get the lengthy lore prompt cached before players log in. New teammates keep asking what that call is for.

The Claude API's `max_tokens: 0` cache pre-warm replaces this `max_tokens: 1` workaround. It leaves no single-token reply to discard, bills no output tokens, and makes the request's intent unambiguous. The normal cache-write charge on `cache_creation_input_tokens` still applies. In Python:

```python
client.messages.create(
    model="claude-opus-5-6",
    max_tokens=0,
    system=[{
        "type": "text",
        "text": SYSTEM_PROMPT,
        "cache_control": {"type": "ephemeral"},
    }],
    messages=[{"role": "user", "content": "warmup"}],
)
```

The response has `content: []` and `stop_reason: "max_tokens"`. When converting the old call, remove `stream: true` if it was set, since that combination is an `invalid_request_error`, and match any adaptive `thinking` and `effort` values used by real traffic.